Hamza Mahlangu runs a small import business and has started doing much of his desk work in Claude. While browsing the Claude marketplace, he finds a listing that offers contract review and wonders who is behind it: a software vendor or actual lawyers.

General Legal is a law firm. Its marketplace listing describes it as one that "combines world-class attorneys with AI-native execution," which is the firm's own characterization of itself. The answer to Hamza's question is therefore that contracts submitted this way go to attorneys for review. The firm reaches Claude users through the General Legal connector, which lets a user open matters, ask questions, respond to an attorney's comments and download the redlined document through Claude. To try it, Hamza would choose "Add to Claude" on the listing.